Between lessons, a piano teacher named Hyun-woo tells Claude for Android to schedule a recital rehearsal for Saturday at 10 AM. He taps the card that Claude shows, and the event doesn't open the way he expected.

Claude for Android works with the device's calendar apps on all Claude plans, so Hyun-woo looks at the calendar app when events aren't opening correctly. He starts by verifying that a calendar app is installed on the phone at all. Because he has tried several over the years, he also checks that his preferred calendar app is set as the default for calendar events. The last check is that the calendar app he is trying to use is up to date. With those three confirmed, he can ask Claude for Android to create the rehearsal again.